Organization and user identifiers are the common ground between OpenTelemetry (OTEL) events and records from Anthropic's Compliance API. OTEL events are the per-event telemetry that Cowork and Claude Code stream to infrastructure you run; Compliance API records include the per-session transcripts that Anthropic retains for later retrieval. Because the same identifiers for the organization and the user appear on both sides, the two data sets can be joined on them.